`ZoomMtg.init()`, the setup call for Zoom Meeting SDK Web Client View, has five UI options that default to true. `showMeetingHeader` shows the meeting number and topic, `videoHeader` shows the video tile header, `isLockBottom` shows or hides the footer, `videoDrag` enables dragging video tiles, and `screenShare` enables browser URL sharing. Two others default to false: `audioPanelAlwaysOpen` keeps the audio panel open, and `showPureSharingContent` prevents overlays on shared content.

```javascript
ZoomMtg.init({
  leaveUrl: '/meeting-ended',
  videoDrag: false,
  audioPanelAlwaysOpen: true
});
```